Each session created from a Claude Managed Agents deployment (beta API) can inherit a spending cap and a set of stored credentials. The cap is applied per session and is written in cents as a string: "500" means $5, not $500. It is reported in the deployment's optional `budget` field, which is missing when no cap was set. The credentials come from vaults, and the deployment lists the IDs of those vaults in `vault_ids`.